Complex work lasting days can be handed to Claude in Slack, leaving the person who asked free to turn to other projects. Claude keeps working in the meantime, and it follows up, requests input or returns once it has finished. Anthropic offers this long-running task handling in Claude Tag, the product invoked by typing @Claude.